**Q: I've read plenty of competitor reports that mix guesses with facts. What rules does marketing-monday follow, and will it change my prices if a rival cuts theirs?**

The marketing-monday skill in Anthropic's Small Business plugin tells Claude to date everything in the competitor scan and to label observed facts and inferences separately. Its rule is: "Never present an inference as an observation." Only material changes carry forward into the weekly brief. A quiet week is reported as a quiet week, in three lines with no padding. Your prices stay where they are, because nothing acts on the competitor intel. A price move or a campaign is the owner's decision.